A studio ships two products: a bedtime-story app for parents and a log-triage tool for engineering teams that already build on Claude. The studio would like to stop carrying model costs for both.

Linked billing, a beta feature of Claude Platform OAuth on the Claude API, lets customers pay for a product's Claude usage through their own Claude organization. It suits a product whose users are mostly Claude Platform customers with such an organization. The log-triage tool matches that description. The story app doesn't, since its parents have no Claude Platform organization, and an organization with only a Claude subscription can't link an app.

The studio also has a condition to meet. To offer Linked billing, its own organization must pay Anthropic directly, through either prepaid credits or invoiced billing.